Claude Startups includes office hours among the member benefits that were announced on the Claude changelog on October 6, 2026. The sessions are virtual, and they are held with Anthropic's Applied AI team. Office hours appear in the announcement together with a free year of the Claude Team plan for companies new to Team, a one-time API credit, and partner offers.